`Anthropic::Model` and `Anthropic::Models` are separate namespaces in the Anthropic Ruby SDK, and the Claude API quickstart uses both. The singular one holds the model constant, `Anthropic::Model::CLAUDE_OPUS_5_6`, which selects `claude-opus-5-6` in the request. The plural one holds `Anthropic::Models::TextBlock`, the class for the text parts of a reply. That class is tested with `block.is_a?` while iterating over `message.content`.

```ruby
message = client.messages.create(
  model: Anthropic::Model::CLAUDE_OPUS_5_6,
  max_tokens: 1000,
  messages: [{role: "user", content: "Define photosynthesis."}]
)

message.content.each do |block|
  puts block.text if block.is_a?(Anthropic::Models::TextBlock)
end
```